After updating to Claude Code 2.1.94, Yusuf, an engineering manager on a Team plan, noticed that his sessions started at a higher effort setting than before, although nobody on his team had touched the configuration. He wanted to know why and how to change it.

The release itself was the cause. Claude Code 2.1.94 changed the default effort level from medium to high for API-key users, users on Bedrock, Vertex or Foundry, Team users, and Enterprise users. As a Team user, Yusuf fell into that group. The level is controlled with the `/effort` command, so he could run `/effort` to choose a different level. A much later release, 2.1.354, changed effort to start at medium on Opus 5.6 and Sonnet 5.6.